**Q: I got my ProGuard/R8 rules and permissions working when I first integrated the Zoom Video SDK for Android. I figure they're set for good now, and I can skip them when I bump the SDK. Am I wrong?**

You are, at least by the guidance in the partner-built Zoom plugin for Claude, which is part of the anthropics/knowledge-work-plugins repository on GitHub. Its Android versioning reference says: "Revalidate proguard/R8 rules and permissions whenever upgrading." The word "whenever" covers every upgrade of the Zoom Video SDK for Android, so a configuration that passed at first integration should be checked again each time the SDK version changes. Two things belong on the upgrade checklist under this advice: the ProGuard/R8 rules and the app's permissions.